**Q: Turned on Skills for our Claude Enterprise org. Members still can't use any. What did I miss?**

Check the code execution setting. Skills require code execution, so enabling Skills alone isn't enough. In Organization settings, both Skills and "Cloud code execution and file creation" must be on before members can use a skill at all. If you can't find that label, look for "Code execution and file creation," which is how some consoles still show the same setting. With both on, an individual skill also depends on whatever capability it needs, such as searching the web or reading files, and it only runs when that capability is switched on too.